`read:org_audit` treats two APIs differently on an Enterprise Admin API key that reaches all linked organizations of a Claude Enterprise parent. Compliance API reads extend to every linked organization. Plugins API reads extend only to those linked organizations that have access to the Plugins API. This applies to keys with that wider reach, since a new key with the scope reaches only the organization it is created in.